A law student finds that when he writes furiously during lectures, he misses half the discussion. He also wants drills before exams, with reasons attached when he gets an answer wrong.

Notability Learn, the AI study layer in the Notability app, offers three kinds of study material, all written by Claude:

- **Flashcards** generated from a user's notes, which answered a years-long user request.
- **Multiple-choice quizzes** with an "Explain This" button; Claude writes both the questions and the explanations behind that button.
- **Live Smart Notes**, where a student hits record and Claude builds a structured summary from the recording in real time.

The third fits the student who would rather listen. As Notability Product Manager Alison Wu said, "Students don't have to worry about whether or not they remembered to write something down. They can simply be present and listen."